**`plugin install` and missing dependencies**

`plugin install` in Claude Code used to stop at "already installed" when run on a plugin that was present. Version 2.1.117 made it install any missing dependencies in that case, and made `claude plugin marketplace add` auto-resolve missing dependencies from configured marketplaces. One release earlier, 2.1.116 had made `/reload-plugins` and background plugin auto-update auto-install missing dependencies from marketplaces the user had already added.

```
claude plugin marketplace add
```